A language-exchange app in Go has a home-made "remember this" tool whose name and schema the developer wrote by hand. Before extending it, the developer checks whether Anthropic defines a ready-made counterpart and what it is called in Go.

Claude Platform has a memory tool among its Anthropic-defined tools, and the Anthropic Go SDK provides it as `MemoryTool20250818Param`. The name follows the SDK's pattern for such tools: a version suffix, here `20250818`, and the ending `Param`.

```go
memory := anthropic.MemoryTool20250818Param{}
```

The empty literal works because `Name` and `Type` on Anthropic-defined tools are `constant.*` types whose zero value marshals correctly; only the tool-search params need an explicit `Type`. Like the other Anthropic-defined tools, the struct is wrapped in `ToolUnionParam` with its matching `Of*` field before it goes into the `Tools:` field of a request.